`ant` CLI support on Amazon Bedrock covers one endpoint and not the other. The CLI can call `bedrock-runtime`, the endpoint with the `InvokeModel` and `Converse` APIs. It doesn't sign requests for `bedrock-mantle`, the endpoint where Claude in Amazon Bedrock serves the Messages API at `/anthropic/v1/messages`. Calls to `bedrock-mantle` belong in cURL or in the Anthropic client SDK, using its Bedrock-specific package or module.